Nothing short of an explicit yes lets Claude save a labor rate, burden rate, margin rule or hourly downtime cost to the plant profile as confirmed. Each saved value is also attributed, with the giver's name and the date attached. Claude must not guess that name, and when nobody has volunteered it, Claude asks whom to record. These attribution and approval requirements come from interview group 10 of the `onboarding` skill in Anthropic's Claude for Manufacturing plugin.